**Q: I've fetched the protected resource metadata from the MCP server. Can I call the authorization server right away?**

Two client-side steps come first in the example flow of the Model Context Protocol (MCP) specification, version 2026-07-28. The client validates the resource server metadata, which is the document that the MCP server returned in its role as OAuth resource server. It also builds the authorization server metadata URL. Only then does it contact the authorization server.

As an example of building that URL, an issuer of `https://auth.example.com` gives `https://auth.example.com/.well-known/oauth-authorization-server` as the first endpoint to try. These steps are the same whether the resource metadata came from the `resource_metadata` URL in a `WWW-Authenticate` header or from a well-known URI.